"Build problems after SDK upgrade" is the last entry in the Android troubleshooting guide for the Zoom Video SDK, part of the partner-built Zoom plugin in Anthropic's knowledge-work-plugins repository. It concerns an Android project that runs into build trouble after moving to a newer SDK release. The entry says to recheck dependency conflicts and packaging options, and then to revisit keep rules and the ABI (application binary interface) packaging configuration.